# Design note: a model retirement dashboard on Google Cloud (Anthropic managed)

**Purpose.** An internal page shows which Claude models are available and when each is scheduled to retire. Its data comes from the beta List Models method, `GET /v1/models`.

**Fetching.** Our deployment is Google Cloud (Anthropic managed), where the URL path holds both the project and the workspace, and gcloud supplies the bearer token:

```bash
curl https://claude.googleapis.com/v1/projects/$ANTHROPIC_GOOGLE_CLOUD_PROJECT/locations/global/workspaces/$ANTHROPIC_GOOGLE_CLOUD_WORKSPACE_ID/invoke/v1/models \
    -H 'anthropic-version: 2026-10-21' \
    -H "Authorization: Bearer $(gcloud auth application-default print-access-token)"
```

**Columns.** Each row shows `display_name`, `id`, `line`, `lifecycle` and `retires_at`. A sample row would read "Claude Opus 5.5", `claude-opus-5-5`, `opus` and `active`, taken from an object whose `type` is `model`. We read `line` directly and never infer it from the ID.

**The retirement column.** `retires_at` is an RFC 3339 datetime string naming the retirement date as currently scheduled. Two decisions follow from its definition. First, every refresh overwrites the stored value, since the schedule stays open to revision until the model actually retires. Second, a `null` renders as "none scheduled", because the field is empty for `active` models and for any model with no retirement date set. The status badge is driven by `lifecycle`, the field that signals retirement, and the date is displayed only for planning.

**Failures.** When a refresh fails, the job records the HTTP status and the value of `error.details.error_code` from the body, if present. List Models can return `organization_on_hold` or `claude_code_key_creator_not_member` there, both under status 400, in addition to the general HTTP errors common to all methods. The dashboard keeps its last good data and displays the recorded code.